"Your own server certificate" has five steps on a Helm install of a Claude Enterprise MCP tunnel, and two of them can be skipped. If you already created a certificate authority (CA) for this option and it's active on the tunnel, use its `ca.crt`. You then leave out step 1, creating the CA, and step 3, adding the CA to the tunnel. A tunnel has two places for CAs and a new CA takes one of them. Issuing the server certificate, checking it, and giving it to the proxy remain.